**Q: As a trademark practitioner, I'd expect the likelihood-of-confusion test to vary by circuit. Does the ip-legal C&D triage account for that?**

It does. The cease-desist skill in the ip-legal plugin of Anthropic's claude-for-legal repository states that trademark likelihood of confusion turns on multi-factor tests, naming Polaroid, AMF and Sleekcraft, depending on the circuit. For that reason it flags the forum's test with `[SME VERIFY]`, a marker asking a subject-matter expert to confirm it. For copyright, the skill frames the claim as access plus substantial similarity, and Claude is told to flag where the claim looks weakest.

The same receive-mode step has Claude flag date issues visible on the face of the incoming letter, including laches, statute of limitations, and registration timing for US copyright statutory damages.